Webpages don't hold still while a browser action waits to execute. Suppose a person allows Claude to upload a file, judging by the page in the latest state report from the browser. By the time the upload runs, that page may be different, because the approval only reflects the reported state. This limit applies to every approval given through the `confirm` callable of the browser toolset, which is in beta in Anthropic's Python and TypeScript SDKs.